Five measurements are singled out for recruiting work in Anthropic's HR plugin. Two concern elapsed days: pipeline velocity and time to fill. The other three are conversion rates, source effectiveness and offer acceptance rate, which look at drop-off between stages, the channels that produce hires and accepted offers. Claude is told to track all five by the `recruiting-pipeline` skill, part of the human-resources plugin in the anthropics/knowledge-work-plugins GitHub repository.